A non-streaming Claude Messages API call that sends the `thinking-display-titles-2026-12-01` beta header and sets `display: "titles"` comes back without status lines. The API has treated the display value as `"omitted"`, which is what it does whenever a request is unable to receive titles. Switching the call to streaming removes that particular obstacle to thinking titles, the beta feature that reports in short lines what Claude is working on.